**Certificate files that didn't survive a copy**

Kenji builds runner images for a robotics company and pasted several certificate and key files into a new image by hand. Claude Code sessions on the new runner now fail at the start. The message contains `reach the self-hosted agent proxy at`, and the reason says that the runner couldn't use its CA or client certificate files.

This reason points at files on the runner's side of the connection to the self-hosted Agent Proxy. A CA is a certificate authority, and the client certificate comes with a client key. Kenji has two checks to make. First, each file must be valid PEM. Second, the client key must match the client certificate, so a key copied from a different pair needs replacing with the right one.